Rafael, a DevOps contractor, is migrating a client's monitoring to a new host. The client's Claude span export has a main address plus a separate address just for traces, and his draft request changes only the main one.

That draft is incomplete. In the Claude API, the export target is a telemetry destination, with a base URL in `endpoint_url` and possibly a `traces.endpoint_url`. When a destination has a `traces.endpoint_url`, an update that changes the hostname or port of `endpoint_url` must also set `traces.endpoint_url`, either to a URL with the new hostname and port or to `null`.

Rafael's body for `POST /v1/organizations/telemetry_destinations/{destination_id}` becomes:

```json
{
  "endpoint_url": "https://collector2.example.com",
  "traces": {"endpoint_url": "https://collector2.example.com/client-traces"},
  "headers": {"x-collector-token": "TOKEN"}
}
```

The headers are included because a hostname or port change first removes every registered header.